**Q: Doesn't every briefing from the litigation-legal `matter-briefing` skill end with the same fixed five-option menu?**

Not quite. The skill in Anthropic's claude-for-legal repository does tell Claude to end with a next-steps decision tree, following the `## Outputs` section of the plugin's `CLAUDE.md` config file. There are five default branches: draft the X, escalate, get more facts, watch and wait, and something else. The skill calls these "a starting point, not a lock-in" and tells Claude to customize the options to the briefing it just produced. The choice among the branches stays with the attorney: "The tree is the output; the lawyer picks."